Custom SQL functions and custom types are the kinds of extension that a 7-phase, persona-driven workflow in the Claude marketplace builds for VillageSQL, which is MySQL with extensions. The structured workflow takes an extension end-to-end, and its marketplace listing describes the result as production-quality. The skill that runs it is `vsql-extension-builder`, part of the VillageSQL Skills plugin.